**The container restarted mid-submit**

A deploy at a bike-rental company killed the container that was submitting review findings to Anthropic. The logs stop before any result, and the developer can't tell whether the answer arrived. She started designing a lock table to prevent double sends.

Resending is enough. The findings answer a Safety Case, Anthropic's notice of flagged messages, through the Safety Cases API, a beta part of the Compliance API on Claude Platform. Sending the same response again returns a 200 response and changes nothing, so the retry is safe whether or not the first attempt landed.

The condition is that the response be the same. Persist the `determination`, `policy_categories` and any `verdicts` before the first attempt and replay those values. Anthropic counts the first response, and any other valid response to a closed Safety Case returns a 400 error with the code `case_closed`.